An unattended `/claude-api latency-optimize` run, one where the user is away, does not modify the Claude API application's files. The claude-api skill workflow instead copies the project into a temporary directory that the session can already write to, then makes and times each change in that copy. It does not use a new branch for this. Every change comes back as a patch file, and that includes the timing code.